**Am I right that the ClickUp connector for Claude only has a handful of tools, basically search and create a task?**

No, it is broader than that. The Claude marketplace listing for the ClickUp connector names 24 tools, and every one of them begins with the prefix `clickup_`. Search and task creation are there, as `clickup_search` and `clickup_create_task`, but they are two of many. The remaining tools cover the workspace hierarchy, reading and updating tasks, comments, file attachments, bulk task operations, time tracking, lists, folders and tags. Examples include `clickup_update_bulk_tasks` for bulk work, `clickup_start_time_tracking` for time, `clickup_create_folder` for folders and `clickup_add_tag_to_task` for tags.